Deleting a batch of specified emails with the Zoom Mail API is done through POST rather than DELETE, at `/emails/mailboxes/{email}/messages/batchDelete`. Modifying a batch is likewise a POST, sent to `/emails/mailboxes/{email}/messages/batchModify`. The Mail reference in the partner-built Zoom plugin, part of Anthropic's knowledge-work-plugins repository, gives their operation IDs as `batch_delete_emails` and `batch_modify_emails` respectively.